**Cleaning up a network inventory**

Technicians at an IT services firm log equipment in free-text notes, and Claude extracts one record per device. The import job rejects rows where the address field reads "same as router" or the owner's contact is only a first name.

A schema for Claude's structured outputs, the feature that holds responses and tool inputs to a JSON schema, can declare a format on a string. The supported formats are `date-time`, `time`, `date`, `duration`, `email`, `hostname`, `uri`, `ipv4`, `ipv6` and `uuid`.

```json
{
  "type": "object",
  "properties": {
    "host": {"type": "string", "format": "hostname"},
    "address": {"type": "string", "format": "ipv4"},
    "owner": {"type": "string", "format": "email"},
    "asset_id": {"type": "string", "format": "uuid"}
  },
  "additionalProperties": false
}
```

Formats differ from length limits: `minLength` and `maxLength` are not supported, so a cap on hostname length needs checking elsewhere.